The Credit burndown chart in the Self-managed tiers view of the Claude for Government Analytics page plots the credit balance, with markers on days credits were added and days credits expired. It projects forward to the estimated date of reaching $0 at the 7-day pace, meaning the average daily spend of all the account's active organizations combined over the trailing 7 days. On the last usable day of the credits shown as expiring, the projection steps down by the amount that would go unspent.